**A deny list for Claude Desktop's built-in tool servers**

The IT lead at a game studio wants Claude in the desktop app to lose every extra ability the app gives it: screen control, the browser, the iOS simulator, scheduled work. She has been guessing at server names one by one.

Claude Desktop gives its own MCP servers specific names, and this managed settings example denies them for Code tab sessions:

```json
{
  "permissions": {
    "deny": [
      "mcp__ccd_*", "mcp__terminal", "mcp__scheduled-tasks",
      "mcp__Claude_Browser", "mcp__computer-use", "mcp__claude-in-chrome",
      "mcp__Claude_Code_iOS_Simulator", "mcp__mcp-registry", "mcp__visualize"
    ]
  }
}
```

One side effect matters for studios whose developers also use the terminal. When the Claude Code CLI reads the same settings, Claude loses the CLI's built-in `computer-use` and `claude-in-chrome` servers as well. The list also isn't permanent, since Desktop can add servers later and each new one needs its own rule.